**From folder name to rule name**

After saving a custom classifier's definition in the repository, you need the name that a Claude Approvals rule will recognize. Look at the folder that holds `def.yml` and put `repo/` in front of it. With the definition at `.claude/classifiers/change_risk/def.yml`, the folder is `change_risk`, and rules in `.claude/approvals.yml` call it `repo/change_risk`:

```yaml
if: "repo/change_risk = low"
```

This naming applies in Claude Approvals, the public beta that Team and Enterprise organizations use to set who must approve a pull request.